Half-finished forms kept turning up at a furniture wholesaler, whose agent keys purchase orders into a supplier's desktop ordering tool. The developer found that the loop picked the first requested action out of Claude's response, performed it, and ignored whatever followed.

That shortcut fails with computer use on Claude Opus 5.6. Through the `computer_toolset_20260801` toolset, which the model requires for operating a screen, Claude can send several actions at once. Each action arrives as a `tool_use` block, so one turn might hold more than one of them.

The agent loop has to handle every `tool_use` block in the turn. For each block, it reads the action from `name` (`Name` in C# and Go) instead of `input.action`, carries it out, and returns a result that echoes the block's `toolset_name`. The wholesaler's fix was to iterate over all the blocks before sending the next request.